Sales reps at a trade show dictate lead notes into a laptop tool over crowded venue Wi-Fi, and Claude cleans the notes up. Connections drop often enough that three attempts sometimes all fail, and the developer wants the Java program to persist a little longer.

In the Anthropic Java SDK, the number of retries is a client setting. The default is two retries after the first attempt. Calling `maxRetries` on the client builder replaces that number:

```java
import com.anthropic.client.AnthropicClient;
import com.anthropic.client.okhttp.AnthropicOkHttpClient;

AnthropicClient client = AnthropicOkHttpClient.builder()
    .fromEnv()
    .maxRetries(4)
    .build();
```

This client retries up to four times. The setting changes only the count. The failures that qualify remain connection errors, timeouts, 408, 409, 429 and 5xx responses, and an `x-should-retry` header on a response still takes priority over the status code.